Wen is a freelance developer testing whether an agent finishes sooner when it is handed some records up front. Using the auto claims tasks in the Claude Cookbooks `desk_agent` package, she needs to build the opening message both ways and answer whatever tools the model calls.

`first_turn(item, *, prefetch=False, big_pages=False)` returns the first user message. With `prefetch` on, that message also carries the claim record and, when the task is a quote, page 1 of the estimate.

```python
plain = first_turn(item)
loaded = first_turn(item, prefetch=True)
result = call_tool(item, name, args)
```

Tool calls go to `call_tool(item, name, args, *, big_pages=False)`, which returns the simulated tool's result as a string. On bad input that string starts with `"ERROR: "`, so Wen can spot a rejected call by checking for that prefix.